`--json` makes the Claude Code command `claude plugin configure` (v2.1.285 or later) print its result as one JSON object on stdout. The contents depend on the mode. Without `--values-stdin`, the object carries the plugin options' `schema` and `choices`, their starting `inputs`, and the `configured` and `unconfigured` option names. With `--values-stdin`, it carries the `saved` option names, plus the `unconfigured` ones when they could be read back.